**Q: What does a Panther customer gain from single-tenant deployment on Amazon Bedrock?**

Anthropic's case study on Panther, the cloud security monitoring platform, lists the benefits of the single-tenant deployment model, in which each customer gets an environment of its own. Each customer has complete data isolation within its own Amazon Web Services (AWS) environment. The deployment integrates directly with existing AWS security tools and services. Customers get granular control over data handling for compliance requirements. They also have secure proxy access to Claude's capabilities without exposing sensitive data. The same list includes up to 60% faster alert triage and response times.